**Q: We pay for Claude through our Google Cloud bill, so I figured Google is who I'd ask about rate limits. Is that right? We're on the Anthropic managed option.**

For rate limits on Claude Models on Google Cloud (Anthropic managed), contact Anthropic Support. Anthropic operates the Claude API on this service, while Google Cloud handles access and the charges come through Google Cloud Marketplace. Anthropic Support is also the contact for Claude itself, which includes models and API errors. One example is an HTTP 404 `not_found_error` for a model that your Anthropic organization can't access, once you have confirmed that the model ID in your request really exists.